# The life of a stored token record in Linked billing

With Linked billing, part of Claude Platform OAuth (a beta service whose endpoints and behavior can change), each linked customer has an OAuth access token that can bill only that customer. Anthropic's Python refresh sample keeps one record per connection, the tie between a customer's Claude organization and one of your user profiles.

```python
@dataclass
class ConnectionTokens:
    refresh_token: str = field(repr=False)
    access_token: str = field(repr=False)
    expires_at: int  # Unix seconds
    refresh_expires_at: int  # Unix seconds
    on_hold: bool = False
    hold_reason: str | None = None  # "lost" or "invalid_grant"
```

Both tokens carry `repr=False`, so printing the object doesn't reveal them. The functions `load_tokens(connection_id)` and `save_tokens(connection_id, tokens)` move the record in and out of your secret store, and you write them yourself.

**At rest.** While the access token has more than `REFRESH_MARGIN_SECONDS = 600` seconds left, `refresh_connection(connection_id, *, force=False)` only reads the record and returns the access token with its expiry. Passing `force=True` refreshes a token that is still far from expiry.

**In flight.** Just before the refresh token leaves the process, the record is saved with `on_hold=True` and `hold_reason="lost"`. The flag means that the refresh token might have been used. If the process dies at this point, the flag survives, and the next call raises `RefreshOnHoldError` without sending anything.

**Replaced.** A `200` answer brings `access_token`, a new `refresh_token`, `expires_in` and `refresh_token_expires_in`. The two lifetimes are added to `issued_at = int(time.time())`, which was taken before the request went out:

```python
tokens = ConnectionTokens(
    refresh_token=body["refresh_token"],
    access_token=body["access_token"],
    expires_at=issued_at + body["expires_in"],
    refresh_expires_at=issued_at + body["refresh_token_expires_in"],
)
```

The new record takes the default `on_hold=False`, so saving it also clears the hold.